A freelance developer is adding a client's payment provider to an online shop, and she does much of her work with Claude. Each time she needs a parameter name, she stops, switches to the provider's documentation site, and hunts for it. She would like to look things up without leaving the conversation.

When the provider publishes its docs with Mintlify, a documentation platform listed on the Claude Marketplace, she has a way to do that. Mintlify's listing calls the feature "Docs in Claude." Every Mintlify site comes with an MCP server, which is the piece that lets a company's users search that company's docs from Claude while they work. Because the listing says this applies to every Mintlify site, the provider's site includes one, and she can use it to search the provider's pages from Claude.